**Reading "From $0.10 / $0.50" for Claude Haiku 5.5**

The headline price of Claude Haiku 5.5 starts with the word "from" because it covers only prompts of up to 100,000 tokens: $0.10 input and $0.50 output per million tokens. Prompts over 100,000 tokens pay five times as much. The fivefold increase applies to input, output, 5-minute and 1-hour prompt cache writes, and prompt cache reads alike.